A head of product hears that legal is adding an automated monitor to the ticket board, and he worries that it will freeze releases or pepper his managers with messages.

The file for the launch-watcher agent, in the product-legal plugin of Anthropic's claude-for-legal repository, rules out both. It sets three limits. The agent does not run full launch reviews: it flags, and a human reviews. It does not block launches, and it makes no changes to ticket status in Jira or Linear. It does not ping product managers directly either. Its list of upcoming launches that likely need review goes to the legal channel, and counsel reaches out if needed. Any message that one of his managers receives about a flagged ticket would therefore come from a lawyer who decided to follow up.